When a Model Context Protocol (MCP) server on version 2026-07-28 closes a subscription gracefully, it answers the `subscriptions/listen` request that opened the stream. If that request had the ID `listen-1`, the answer can look like this:

```json
{ "jsonrpc": "2.0", "id": "listen-1", "result": { "resultType": "complete", "_meta": { "io.modelcontextprotocol/subscriptionId": "listen-1" } } }
```

This is a success message rather than an error, and the schema names it `SubscriptionsListenResultResponse`.